Mounting a GitHub repository in a Claude Managed Agents (beta) cloud sandbox can give the agent skills as well as code. The platform discovers them a single time per session, from the branch or commit checked out at session start, so edits made later in the session are not part of that discovery. Only cloud sandboxes get this automatic loading. The location that is scanned is the repository's root `.claude/skills` directory.